**Comparing the Loan Officer, Team Member and Partner Tools in nCino Mortgage Admin MCP**

The Claude marketplace plugin nCino Mortgage Admin MCP lists tools whose names all begin with the prefix `ncino_mortgage_`. Three groups of them concern loan officers, team members and partners, and the groups overlap without being identical.

| Verb | Loan officer | Team member | Partner |
|---|---|---|---|
| create | `ncino_mortgage_create_loan_officer` | `ncino_mortgage_create_team_member` | `ncino_mortgage_create_partner` |
| get | `ncino_mortgage_get_loan_officer` | `ncino_mortgage_get_team_member` | `ncino_mortgage_get_partner` |
| disable | `ncino_mortgage_disable_loan_officer` | `ncino_mortgage_disable_team_member` | `ncino_mortgage_disable_partner` |
| enable | `ncino_mortgage_enable_loan_officer` | `ncino_mortgage_enable_team_member` | `ncino_mortgage_enable_partner` |

Four verbs are shared. Create, get, disable and enable each appear for all three kinds of record, with only the final part of the name changing.

Differences show up beyond those four. Loan officers and team members each have a change-org tool, named `ncino_mortgage_change_loan_officer_org` and `ncino_mortgage_change_team_member_org`. The tool list in the marketplace listing shows no matching name for partners. A demote tool, `ncino_mortgage_demote_loan_officer`, appears there for loan officers and has no listed counterpart in the other two groups.

One safeguard is described for the plugin as a whole rather than for any single group. According to the listing, destructive actions are flagged so that Claude asks for confirmation before running them.